Uploading a Skill from the Claude Console triggers no automated security scan, and neither does any other upload through `/v1/skills`, the Skills API. For Skills used on the Claude API, version pinning and the manual review checklist are the protections to lean on. Certain data handling configurations, among them HIPAA readiness, zero data retention (ZDR) and customer-managed encryption keys (CMEK), likewise leave an organization without scans. These are exclusions from Claude Enterprise's Skill content scanning for claude.ai and Claude Cowork.